**Q: Why would a Claude Messages API request that names one of our custom skills come back with a 409?**

Look at `error.details.error_code` in the response body. If it reads `skill_read_blocked_undecryptable`, a custom skill named in the request is stored under an encryption key state that your workspace cannot currently decrypt. The problem is with how the stored skill is encrypted relative to what the workspace can decrypt at the moment.

On `POST /v1/messages` this code carries HTTP status 409. For a streaming call, that status applies when the API rejects the request before the stream starts. After the stream has begun the status is already 200, and a later error arrives through the stream without a status of its own.